**Reading an image reference in the MCP Registry**

A value like `quay.io/myorg/my-mcp-server:1.0.0` has four parts: the registry (`quay.io`), the namespace (`myorg`), the repository (`my-mcp-server`) and the tag (`1.0.0`). References such as `docker.io/user/app:1.0.0` and `ghcr.io/user/app:1.0.0` follow the same shape, and the last part can be given as a digest instead. This `registry/namespace/repository:tag` pattern is what the MCP Registry (currently in preview) expects in the `identifier` field of a Docker/OCI package in `server.json`.

```json
"identifier": "quay.io/myorg/my-mcp-server:1.0.0"
```